Two clients can call the Claude Files API successfully and still get responses in different shapes. The cause may be a leftover header. A client written while the API was in beta can go on sending its beta header and is not rejected, but it is answered in the old beta response shapes. The header to look for is `files-api-2025-04-14`, which stopped being required when the Files API left beta.